**`connection_id` and `user_profile_id` in a revocation request**

`connection_id` and `user_profile_id` are the two ways to name the target of a request to `https://auth.claude.com/v1/oauth/revoke` in Linked billing, part of Claude Platform OAuth (beta). `connection_id` ends that one connection, and it is the field to use when you have the ID. `user_profile_id` is sent in its place and ends every connection of your app on that profile, even one that the customer made after you stored your IDs.

```json
{
  "connection_id": "ocon_01HV9Z",
  "client_id": "clid_01ABcDeFgHiJkLmNoPqRsTuV",
  "client_assertion_type": "urn:ietf:params:oauth:client-assertion-type:jwt-bearer",
  "client_assertion": "YOUR_CLIENT_ASSERTION_JWT"
}
```